**Did AirOps give a talk at Code w/ Claude 2026, and can I still watch it?**

Yes. The session is titled "How AirOps chases friction to build AI products with Claude," and it is available as a recording. It was part of Code w/ Claude 2026. In the talk, AirOps shared what the session description calls "opinionated lessons" from building AirOps Next, which comprises Quill, Playbooks and Inbox. AirOps built AirOps Next on top of two Anthropic offerings, Claude Managed Agents and the Claude Agent SDK. The setting for those lessons is content marketing, a specialized professional workflow into which AirOps shipped its agents.